**Troubleshooting: an MCP client seems unaware of changes on the server**

**Symptom.** A client using the Model Context Protocol (MCP) calls tools successfully. It sends a Call Tool Request when Claude needs a tool, the server runs the tool, and a Call Tool Result comes back with the output. Yet after the server's tools change or a resource is modified, the client behaves as if nothing happened.

**Background.** MCP messages fall into two main categories, request-result messages and notification messages. Working tool calls show only that one request-result exchange gets through. News of a change is carried by notifications, which are a separate category:

- A Tool List Changed Notification signals that the available tools are now different.
- A Resource Updated Notification signals that resources have been modified.

**Check 1: does the client assume the server only replies?** MCP is a bidirectional protocol, and servers can initiate communication just as clients can. A client designed only to send requests and read results leaves out the messages that a server starts on its own.

**Check 2: does the transport allow the message in that direction?** Some transports restrict which message types can flow which way, and the streamable HTTP transport is among them. Confirm that the notifications you rely on can travel from server to client over the transport in use. If they cannot, revisit the choice of transport for this use case.

**Check 3: are you treating silence as evidence?** Notifications are one-way and need no response, so the lack of a reply from the client says nothing about whether a notification reached it.